**Q: Conflicts of interest: does the protocol template in anthropics/healthcare only care about real ones?**

No. Section 10.1.12, Conflict of Interest Policy, of the clinical trial protocol template in the clinical-trial-protocol skill (Anthropic's anthropics/healthcare repository) covers both kinds. Its instruction reads: "This section should include a description of how the study will manage actual or perceived conflicts of interest." A protocol written from the template therefore has to explain how the study handles perceived conflicts as well as actual ones. Bracketed example text follows the instruction as a guide that authors customize as needed, and the italic instruction itself is deleted from the finished protocol.